**Worked example: a suspect lot at a plant that runs on exports**

Suppose a plant with no live maintenance connector asks Claude to take a suspect lot through `inspection-to-capa`, the quality-chain skill in Claude for Manufacturing. The scenario is hypothetical; the handling follows the skill's instructions.

The traceability records for the lot turn out to be incomplete. Claude widens the suspect scope in the nonconformance report (NCR) and explains why. The skill prohibits narrowing the scope to make the number look better. At the first approval gate Claude loads `shared/approval-gates.md`, which applies at both gates, and it uses `shared/contracts/ncr.md` for the handoff and for what blocks the member skill `root-cause-capa`.

Before correlating anything, Claude checks how fresh each export is and records every source's coverage window in the evidence appendix. A scheduled export that had silently stopped would leave a hole that looks like missing evidence when it is missing data.

Maintenance history came through the scheduled export. The skill calls the lack of Limble or any other CMMS (maintenance management system) connector minor, as the maintenance-correlation check runs on the export unchanged. Claude still labels maintenance as export-sourced in the appendix, because a repair logged after the last export is absent from the timeline.

Next, the sensor clock cannot be aligned with the inspection clock. Step 4 refuses to correlate the two. The analysis that does not rely on timing still runs, and the output marks which is which.

Before stating any figure, Claude loads `shared/computed-figures.md`. For reporting, `shared/live-dashboard.md` covers the Quality Register (one row per NCR, the banner, the fallback), and `shared/command-center.md` covers the Quality page and when "updated" may be said.